Guest messages at a small hotel group are answered by Claude, and the engineer trimming the bill accepts changes by gut feel. Today's candidate lowers effort. Replies score about as well and the run is clearly cheaper, but the saving did not arrive the way she predicted.

An eval-driven cost-reduction search replaces gut feel with three adoption gates, registered before round 1:

1. **Quality band:** the held-out score stays within a named band of the incumbent, the configuration now in use.
2. **Cost margin:** the candidate is strictly cheaper beyond a registered margin, at the stated pricing basis.
3. **Mechanism:** the predicted cause of the saving appears in the measurements.

A prompt edit, effort cut or model swap is adopted only if all three pass. Her candidate clears two and fails mechanism, so it is rejected.